**Upkeep of Claude Tag memory notes**

Memory notes, the notes Claude Tag saves for use in later threads, keep accumulating as Claude works, so they can go out of date when an organization changes. Three requests maintain them, and they can be made at any time.

View what Claude has picked up:

```
@Claude what do you remember about this channel?
```

Correct a wrong note:

```
@Claude remember for this channel: [corrected version]
```

Prune a stale note:

```
@Claude that's outdated, forget the entry about [topic]
```